**Rollout plan: one newer model across three business units**

A company operates three self-hosted Claude Managed Agents deployments on the same server release and wants all of them to use a Claude model that postdates it. The agent definitions name the model by its Claude API ID and stay unchanged. Each deployment's `inference.provider` value determines the settings work.

| Unit | `inference.provider` | Model calls go to | Setting to edit |
| --- | --- | --- | --- |
| Retail | `vertex` | Claude Models on Google Cloud (Google managed) | `model_id_overrides` |
| Logistics | `foundry` | Microsoft Foundry | `model_id_overrides` |
| Research | `gateway` | The company's own model gateway | `model_map` |

**Retail.** The Google Cloud account uses the Claude API ID for this model. The override is still added, with the Claude API ID mapped to that identical ID.

**Logistics.** The team adds the model to `model_id_overrides` too. Should the Foundry account turn out to use the Claude API ID, the same self-mapping applies.

**Research.** Nothing about the model's newness changes the routine. Under `gateway`, each model goes into `model_map`, and this one joins the models already there.

**All units.** Retail's agents use `system.message` events with their current model, and the team proposed running the new model through Research's gateway to keep those events on. That would not help. For a model newer than the server's release, the events default to off with every provider, including `anthropic` and `bedrock`. The model entry setting `system_message_supported` is to be reviewed before anyone enables them.

Each unit restarts its servers after editing the settings.